# Worked Example: Reading a Get Invite Response from the Claude API

A request to the Claude API's Get Invite endpoint (`GET /v1/organizations/invites/{invite_id}`) has this example 200 response:

```json
{
  "id": "invite_015gWxCN9Hfg2QhZwTK7Mdeu",
  "accepted_at": "2019-12-27T18:11:19.117Z",
  "created_by": {
    "type": "user_actor",
    "user_id": "user_01WxYzAbCdEfGhJkMnPqRsTu"
  },
  "email": "user@example.com",
  "expires_at": "2024-11-20T23:58:27.427722Z",
  "invited_at": "2024-10-30T23:58:27.427722Z",
  "rbac_group_ids": [
    "string"
  ],
  "role": "admin",
  "status": "pending",
  "type": "invite"
}
```

The ten top-level fields fall into four groups.

**Identity.** The top-level `type` is `"invite"`, and the `id` carries the prefix `invite_`, here `invite_015gWxCN9Hfg2QhZwTK7Mdeu`.

**Creator.** `created_by` is a nested object rather than a plain string. It has its own `type`, set to `"user_actor"`, alongside a `user_id` of `user_01WxYzAbCdEfGhJkMnPqRsTu`. The response therefore contains two keys named `type` at different levels, and code has to read the one it intends.

**Times.** Three fields hold timestamps written as strings: `accepted_at`, `expires_at` and `invited_at`. The last of these is `"2024-10-30T23:58:27.427722Z"` in this example, and `expires_at` is `"2024-11-20T23:58:27.427722Z"`.

**Invite details.** The `email` field is `"user@example.com"`, `role` is `"admin"`, and `status` is `"pending"`. The remaining field, `rbac_group_ids`, is an array whose elements are strings, shown here with the single placeholder element `"string"`.

To answer the question "what role and status does this invite have?", a reader takes `role` and `status` from the top level and gets `"admin"` and `"pending"`. To find the creator's ID, the reader descends into `created_by` and takes `user_id`.